A tag value in Claude Enterprise project tags (beta) is the code assigned to a project under a reporting category, for example `CC-1042` under the tag `cost_code`. Values can be up to 256 characters long and can include spaces and commas. Values that rely on invisible characters are rejected, which covers combined emoji and some Persian or Sinhala words. Tag names follow a stricter rule than values do: they are lowercase with no spaces.